**My understanding is that a Tier 2 MCP SDK has to reach Tier 1 eventually or it gets kicked out. Is that right?**

No, an SDK is allowed to remain in Tier 2 indefinitely. What SEP-1730, the Model Context Protocol (MCP) proposal created on 2025-10-29, asks for is a published roadmap, and that roadmap can take one of two forms. The first shows intent to achieve Tier 1, the "fully supported" level. The second applies when the SDK will stay in Tier 2: its maintainers must publish a transparent roadmap that describes the direction of the SDK and gives the reasons it is not feature complete. Either way, reading the roadmap tells you which path a Tier 2 SDK is on.